Three months into using Claude in Slack, a head of operations wants to know what it remembers, what it runs on a schedule, and what it has changed in the team's tools. Claude Tag, Claude working in Slack channels, spreads these answers across a few places. An Owner can open, edit, or delete each workspace's and channel's memory files, though deleting a memory file doesn't delete session transcripts. The Activity page lists scheduled work. Actions in connected tools show up in those tools' own logs under Claude Tag's service accounts. One category won't appear under those accounts: work done with a member's personal claude.ai connectors is recorded under that member's name, so a full review covers both.